**Why posting back a downloaded Claude Desktop configuration returns 400**

Sending a freshly read Claude Desktop configuration straight back to the Admin API fails with `400`, since the read includes `version`, `checksum` and `updated_at`, which a write rejects. Sending only the edited part is also wrong, because a write swaps out the whole document. A valid body carries `config`, `status` and `group_settings` in full, and it may add `expected_version`. Those are the only fields that a POST to `desktop_config` takes.